# Comparing bundled skills, Code Mode, and Claude Ship

All three of these Claude Code terms describe Claude taking on more than a single action, but they work at different levels.

| | What it is | What it's for |
|---|---|---|
| Bundled skills | Prompt-based playbooks included with Claude Code | Work that Claude orchestrates from a detailed prompt |
| Code Mode | An experimental feature | Making several tool calls in one step |
| Claude Ship | A set of agents | Getting GitHub pull requests ready to merge |

## Bundled skills

`/batch`, `/code-review`, `/debug`, and `/loop` are bundled skills. A built-in command executes fixed logic, whereas a bundled skill supplies a detailed prompt and leaves the orchestration to Claude. That difference is why bundled skills can spawn agents, read files, and adapt to your codebase.

## Code Mode

Tools are what let Claude act rather than only advise, and Code Mode changes how Claude calls them. Claude writes JavaScript that makes several calls, and Claude Code runs that JavaScript in your session. The feature is experimental.

## Claude Ship

Claude Ship consists of Code Review, PR Steward, and Claude Approvals. These agents help a team move its GitHub pull requests toward being ready to merge.

## Matching a need to a term

- A developer who wants a ready-made playbook to invoke from the prompt is looking for a bundled skill.
- Someone asking how Claude can combine several tool calls into one step is asking about Code Mode.
- A team that wants agents to help prepare its GitHub pull requests for merging should look at Claude Ship.